# How to Verify Inputs Before Assembling an Initiating-Coverage Report

The `initiating-coverage` skill, part of the equity-research plugin in Anthropic's `financial-services` repository, opens its Task 5 (Report Assembly) with an input checklist. Work through it before any of the final report is written.

**Step 1: Check the Task 1 company research.** Confirm that the document exists and runs 6,000-8,000 words. It should contain management bios for 3-4 executives at 300-400 words each, a competitive analysis covering 5-10 competitors, and a risk assessment listing 8-12 risks.

**Step 2: Open the Task 2 financial model.** The file has to exist and open. Look for 5 years of projections and for Bull, Base and Bear scenarios. Then count rows: the revenue-by-product table should have 20-30 and the revenue-by-geography table 15-20.

**Step 3: Review the Task 3 valuation.** The analysis must be complete, with a price target determined and a recommendation set to BUY, HOLD or SELL. The DCF (discounted cash flow) analysis needs its sensitivity table, and the comparable companies analysis needs its statistical summary.

**Step 4: Inventory the Task 4 charts.** There should be 25-35 chart files that are accessible and can be opened, along with a chart index. Four charts are mandatory:

- revenue by product, as a stacked area chart
- revenue by geography, as a stacked bar chart
- DCF sensitivity, as a heatmap
- a valuation football field

**Step 5: Act on the result.** One failed check is enough to halt the work. The skill's wording is: "Stop and complete missing task first."